**Q: I'm reading a colleague's agent code and found `"role": "system"` in the middle of `messages`, with a `clear_at` key. Is that a bug?**

It's deliberate. That entry is a turn-scoped system message, a beta feature of the Claude API. It lives inside the `messages` array alongside user and assistant turns, and it has this shape:

```python
{"role": "system", "content": "...", "clear_at": "next_user_message"}
```

The value `"next_user_message"` tells the API to clear the entry once a later user message exists in the conversation, so the instruction is temporary. Check that your colleague's requests also send the beta header `mid-conversation-system-clear-at-2026-08-21`, which the feature requires. One use is a short per-turn reminder in a Claude Fable 5.1 tool loop.